**Glossary of terms around Claude's customer-managed keys**

**Access Transparency.** An Anthropic feature that can be switched on as a side effect of attaching a customer-managed key. The effect may reach a single workspace or the whole organization.

**AWS KMS, Azure Key Vault, Google Cloud KMS.** The three services able to hold a customer-managed key. In every case the key is created by the customer, in the customer's own instance of the service.

**Claude Admin.** The role, identified as `roles/claude.admin`, that a person must hold to set up a customer-managed key for Claude Models on Google Cloud (Anthropic managed).

**Claude Models on Google Cloud (Anthropic managed).** One of the products that supports customer-managed keys. Of the three key services, it uses Google Cloud KMS.

**CMEK.** Short for customer-managed encryption keys. This is the feature to reach for when you want data that Claude stores to be encrypted with a key that you keep in your own cloud.

**Control of the key.** Under CMEK, control stays with the customer even though Anthropic uses the key. In practice, the customer is able to rotate the key, audit its use, and remove Anthropic's access.

**Data at rest.** Stored data, which is what a customer-managed key is applied to. Anthropic encrypts certain data at rest with the customer's key, and some data stays under Anthropic's own key.